Eleven Illinois deadline types await a supervisor's confirmed ranges in the Claude for Law School Clinics plugin. Four concern housing: eviction response, nonpayment notice, lease-breach notice and Chicago RLTO deposit return. Three are statutes of limitations. The rest are the answer to a complaint, the small claims answer, the civil notice of appeal, and an Illinois Human Rights Act suit following an IDHR right-to-sue. Each range is a `[FILL IN]` placeholder in the Illinois table of `legal-clinic/references/plausibility-bands/IL.md` in Anthropic's claude-for-legal repository.